WG Leads of the MCP Core Primitives Working Group (WG), part of the Model Context Protocol community, decide some matters autonomously: meeting logistics and scheduling, proposal prioritization within the group, and triage and closure of in-scope SEPs. SEP triage and closure carries one condition, a documented rationale. Technical design within scope is decided by WG consensus instead, and approval of new WG Members rests with WG Member sponsors.